A code-review service built on Claude Platform on AWS caches large repositories. Refused reviews get resent to a second model by the service's own code, and each resend pays to write the whole repository to that model's cache. The developer is choosing a model and wants these retries billed lower.

Fallback credit handles this on the Messages API. With the `fallback-credit-2026-07-01` beta on both requests, the refusal returns a token, and the retry that sends it pays the cache read price for what the first model read from its cache.

On Claude Platform on AWS the beta lists eight models: Claude Fable 5.2, Claude Fable 5.1, Claude Fable 5, Claude Opus 5.6, Claude Opus 5.5, Claude Opus 5, Claude Sonnet 5.6, and Claude Sonnet 5.5. No Claude Mythos model is among them, though the Claude API lists Mythos 5.2 and 5.1.